# Implementation notes: a `withdraw` helper for the Claude Python SDK

An application that often takes tools away from Claude can wrap the system message in a small function. The feature behind it is mid-conversation tool changes, in beta on the Messages API.

```python
import anthropic

client = anthropic.Anthropic()

TOOLS = [
    {
        "name": "get_weather",
        "description": "Get the current weather for a location.",
        "input_schema": {
            "type": "object",
            "properties": {
                "location": {"type": "string", "description": "City name"},
            },
            "required": ["location"],
        },
    },
]


def withdraw(name):
    return {
        "role": "system",
        "content": [
            {"type": "tool_removal", "tool": {"type": "tool_reference", "name": name}},
        ],
    }


response = client.beta.messages.create(
    model="claude-opus-5-6",
    max_tokens=1024,
    betas=["inline-tools-2026-09-15"],
    tools=TOOLS,
    messages=[{"role": "user", "content": "Say OK."}, withdraw("get_weather")],
)

for block in response.content:
    if block.type == "text":
        print(block.text)
```

`TOOLS` is passed unchanged, the removal follows the user turn, and the loop prints the text blocks of the reply. Callers of the helper have three rules to respect.

**Pass a declared name.** Calling `withdraw("get_forecast")` against this `TOOLS` list produces a 400 error. On the Claude API the failure is identified by `error.details.error_code` equal to `tool_reference_unresolved`. When tools change by reference, the whole set belongs in `tools` from the first request.

**Check the position.** The returned message cannot come directly after a paused turn, and the usual placement rules for mid-conversation system messages apply to it as well.

**Track availability by position.** A block acts from where it appears onward. `get_weather` is offered from the start because that is the default for a declared tool, and it stays withdrawn after the removal until a `tool_addition` block offers it again. A tool declared with `defer_loading: true` begins in the opposite state, withheld until a `tool_addition` block surfaces it.